Half a morning went into debugging a ski resort's lift-status MCP server before anyone asked whether Claude's request had reached it. The team wants a fixed sequence for next time.

A failed request through a Claude Enterprise MCP tunnel has three points of failure. With the last 15 minutes of the `tunnel-client` and `mcp-proxy` logs open, check them in this order:

1. The tunnel client's connection to Anthropic.
2. The TLS handshake between Anthropic and the proxy.
3. The proxy's routing to the MCP server.

The server's own status shows up only at the third point, in a `request completed` line. If the logs show nothing for the request, the team moves to the organization, certificate, and route checks in the troubleshooting for "Adding the connector fails, or no tools appear". Research preview tunnels are covered on release 3.0.0 or later.